**The EFS key service account**

`cmek-service@pinnacle-antfort-ar-us.iam.gserviceaccount.com` is the `us` address of the key service for Enterprise Frontier Safeguards (EFS, in beta) on Claude models on Google Cloud. A platform that uses its own Cloud KMS key grants this account two roles on the key. Run both commands for each region that the key serves, with `ar-us`, `ar-eu`, or `ar-global` in the address:

```bash
gcloud kms keys add-iam-policy-binding KEY \
  --project=KEY_PROJECT_ID --keyring=KEY_RING --location=LOCATION \
  --member=serviceAccount:cmek-service@pinnacle-antfort-ar-us.iam.gserviceaccount.com \
  --role=roles/cloudkms.cryptoKeyEncrypterDecrypter

gcloud kms keys add-iam-policy-binding KEY \
  --project=KEY_PROJECT_ID --keyring=KEY_RING --location=LOCATION \
  --member=serviceAccount:cmek-service@pinnacle-antfort-ar-us.iam.gserviceaccount.com \
  --role=roles/cloudkms.viewer
```